A fleet-telematics vendor is bidding for three customers, one on AWS, one on Google Cloud, and one on Microsoft Foundry. Its architect needs to confirm that a single model can serve all of them.

Claude Fable 5.2 can. It is available on the Claude API to all customers, on Claude Platform on AWS, on Amazon Bedrock, on Claude Models on Google Cloud (both Anthropic managed and Google managed), and on Claude in Microsoft Foundry.

The model ID is `claude-fable-5-2` on every one of these except Amazon Bedrock. Bedrock takes an inference profile ID, such as `global.anthropic.claude-fable-5-2`, and serves the model on the `bedrock-runtime` endpoint only. The architect should therefore ask the AWS customer which offering it uses, since Claude Platform on AWS and Amazon Bedrock need different identifiers.